**Q: Setup for Daily brief finished cleanly, so I guess the agent's preferences file got created with everything else?**

Not yet. In the Daily brief quickstart for Claude Managed Agents, `ant apply` creates the `preferences` memory store but not the file inside it. The agent reads `/preferences.md` from that store at the start of every run and cannot edit it, so you write the file yourself. Copy the example, then fill in who you are, your channel IDs, repositories, destination channel and length cap, and seed it into the store:

```bash
cp preferences.example.md preferences.md
scripts/seed-preferences.sh preferences.md
```

To change anything later, edit the file and seed it again. The edit takes effect on the next run.